**Q: We have two Claude API products, a research tool and a coding agent. Can one effort decision cover both?**

Decide them separately. Effort, set with `output_config.effort` on models that expose it, scales Claude's thinking and tool-call depth, and what you lose by lowering it depends on the shape of the workload.

In Anthropic's published runs, research and knowledge work had nearly flat curves, so lower effort cost little accuracy. Long-horizon coding showed a real tradeoff: each step down gave up single-digit points of pass rate in exchange for a substantially lower cost per task.

Expect the research tool to tolerate a lower setting more easily than the coding agent. These results are directional and the curve also differs by model, so run an effort sweep for each product on the model it uses.